For months, Tomás has learned to work with Claude in code by patching together blog posts: one on writing prompts, another on letting the model call his functions, a third on pulling in company documents. He is about to ship an internal support tool and suspects he has gaps.

One Claude Academy course covers that ground in a single place: Building with the Claude API. It addresses the full spectrum of working with Anthropic models through the Claude API. The topics are prompting, tool use, RAG, agents, MCP (Model Context Protocol), and production patterns. Tomás should plan real time for it, because it runs about 9 hours across 67 lessons and 8 quizzes. It is one of the three "Start here" courses at academy.claude.com/products/platform.